Removing or reordering redirect URIs ordinarily needs no domain proof on a live Sign in with Claude app, which is a beta feature. At one time even those edits require the homepage's domain to be proven, and any added non-local URI needs a proven domain of its own, while previously registered URIs stay free of proof. That time is while Anthropic has the app under review.